**Changing the style in a Claude Code session that ignores `.claude/settings.local.json`**

When Claude Code refuses a style switch because the session doesn't load local settings, there are two fixes. The first is to include `local` among the setting sources and retry the switch. The second is to store the style somewhere the session does read, such as `~/.claude/settings.json` or the project's `.claude/settings.json`. Applications built on the TypeScript Agent SDK use the inline `settings` object for this rather than a file. In either location, the key to set is `outputStyle`.